If Claude starts moving Google Drive files in a fresh Claude in Chrome chat without seeking permission, the chat may be in Auto mode, where new chats often begin and Claude may act unprompted. Tighter control comes from approving actions yourself and picking "Allow once" over permitting the entire site, bearing in mind that a single approval may span multiple steps. The setting for this is "Manual", which some menus call "Manually approve".